# Briefing for administrators: policy and sandbox changes in Claude Code 2.1.90 to 2.1.92

Claude Code is Anthropic's agentic coding tool for the terminal. Three consecutive releases changed what administrators can lock down and which actions get approved automatically.

**Startup can depend on fresh policy.** Version 2.1.92 introduced the policy setting `forceRemoteSettingsRefresh`. Once it is set, the CLI does not start until remote managed settings have been freshly fetched. If that fetch fails, the CLI exits. This behavior is called fail-closed, because a failed fetch stops the program.

**Inline shell execution can be switched off.** The `disableSkillShellExecution` setting arrived in 2.1.91. It disables inline shell execution in three places: skills, custom slash commands and plugin commands.

**Unix-socket blocking returned on Linux.** As of 2.1.92, the Linux sandbox ships its `apply-seccomp` helper in both the npm build and the native build. Including the helper restored the blocking of unix sockets for sandboxed commands.

**Automatic approval narrowed.** Release 2.1.90 added `.husky` to the protected directories in acceptEdits mode. It also took two commands, `Get-DnsClientCache` and `ipconfig /displaydns`, off the auto-allow list, and the changelog gives DNS cache privacy as the reason.

**One visible side effect in 2.1.90.** The `--resume` picker stopped listing sessions created by `claude -p` or by SDK invocations. Users who look there for such sessions will no longer see them.